Sharing a custom Claude skill hands all of its files to the recipients, so a password or API key written into a script, or anywhere else in the skill folder, would reach them too. Credentials of any kind are therefore left out. A script may still need an outside service, and the way to provide access is one where every user signs in under their own account. That mechanism is a connector for the service, which the skill has Claude use in place of embedded credentials.